A revenue-cycle analyst reviewing outpatient claims keeps seeing extra codes drawn from routine social-history lines, such as a note that the patient smokes or has a stent. He wants a rule for when these belong. The `icd10-cm-skill` in Anthropic's Claude for Healthcare plugin leaves status, lifestyle and counseling codes off the claim. It lists nicotine dependence (F17.x), alcohol use (F10.x), long-term medication (Z79.x), device/stent status (Z95.x) and counseling (Z71.x). The exception applies when the item is a substantial focus of the visit rather than a passing mention or a routine social-history line. So a single intake line about smoking does not earn F17.x, while a visit that substantially centers on the patient's nicotine dependence can carry it. The skill's underlying principle is that a claim reflects the encounter, not the chart.